Anthropic's Carta Healthcare case study tells of an experienced abstractor at a large multi-entity health system that abstracted NSQIP cases by hand. She was quite skeptical of AI before using Lighthouse, Carta's Claude-powered abstraction platform. She met with Carta's product team, shared detailed feedback and worked closely with engineering to refine it. Today she uses Lighthouse as a second set of eyes on complex cases, where it helps catch subtle details like post-op medications. In her words, "Lighthouse doesn't replace my judgment, it enhances it."